`rate_limits.spend_limit` is an object in the JSON that Claude Code sends to a status line script on stdin. It describes the spend limit that applies to you when you work behind a Claude apps gateway with spend limits. The object shows up only after the session's first API response, and it needs Claude Code v2.1.251 or later.